# Worked example: passing an outside email to Claude while an async call runs

A support agent on the Claude Messages API uses async tools, so a slow call can stay in `status: "running"` while Claude calls other tools. One of those tools reads a customer email. An email is text from outside your control, and its sender might embed instructions meant to redirect Claude. That is indirect prompt injection, and it can arrive through any tool, just as it can through tickets, build logs or fetched pages.

The Python function below prepares the email body before it becomes a result:

```python
def prepare_email(body):
    escaped = body.replace("<", "&lt;").replace(">", "&gt;")
    return "This is the body of an email from an outside sender:\n" + escaped
```

Two things happen here. The angle brackets are escaped, with `<` becoming `&lt;` and `>` becoming `&gt;`. The code also states where the text came from, in the same result that carries it. For the body `<b>Refund approved</b>`, the output is:

```text
This is the body of an email from an outside sender:
&lt;b&gt;Refund approved&lt;/b&gt;
```

That string goes in the `tool_result` block for the email call. A different tool in the same agent that returns source code for Claude to edit would skip the escaping, since Claude must see that text exactly.

Labeling, escaping and treating output as untrusted reduce the risk without eliminating it. The email can't get past an approval check in your code. It could still influence which already approved refund Claude issues, which value it picks from your list, or when it acts.